**Can I ask for the workflow while the run is still going?**

*My Claude Managed Agents run is halfway through and I'm curious about the dynamic workflow behind it. Someone told me I can simply ask the agent at any time, for free.*

Asking the agent is the right route, but the timing and the price are both wrong. In Managed Agents (beta), having the agent print the workflow is a paid turn in the session, and you do it only once the work is finished and no run is open.

To know when that is, add each `workflow_run_id` from `workflow_run.created` to a set and remove it on `workflow_run.status_ended`. The work is done when the set is empty and `session.status_idle` arrives with stop reason `end_turn`. If the session belongs to someone else, get their approval for the paid turn first.